Priya manages a small design agency that works with a printing company through a single Slack channel both firms belong to. Her team already asks Claude questions in their internal channels, and she wants to know whether the assistant can also help in the channel they share with the printer.

Channels of that kind, shared with another organization, are called Slack Connect channels. On October 14, 2026, Anthropic's Claude changelog announced that Claude Tag is now supported in them. The entry is marked as a beta. Support means Claude can answer in a channel like Priya's, but it does not start doing so on its own: the capability is off by default, and an Owner or a Claude Tag admin has to allow it first.